A regional airline's data team processes each new file from a Claude-based crew-scheduling helper once, remembering it by name. The design is safe only where a name cannot be written over, so the team needs to know which folders promise that.

In an Enterprise Frontier Safeguards (EFS) customer-held Amazon S3 bucket, four kinds of write by Anthropic's transcripts and review roles must carry an `If-None-Match` header: transcripts, probes under `transcripts/test-setup/*`, review summaries and review notices. Their policy statements include:

```yaml
"Null":
  s3:if-none-match: "false"
```

The condition makes the header mandatory, and with it S3 refuses a write onto a name that is taken.

Review cases are the exception. `ReviewWritesCasesNamingTheKey`, the statement for `review-cases/*`, has no such condition, so the policy does not stop a write onto an existing case name. The team should not rely on names alone in that folder.